`"type":"ws"` marks an MCP (Model Context Protocol) server entry in Claude Code as a remote WebSocket server. You put such an entry in `.mcp.json` or pass it to `claude mcp add-json`:

```bash
claude mcp add-json socket-server \
  '{"type":"ws","url":"wss://mcp.example.com/socket","headers":{"Authorization":"Bearer YOUR_TOKEN"}}'
```

Authentication for WebSocket servers works through headers only. Either write a static token into `headers`, as the example does, or generate one at connect time with `headersHelper`. Choose HTTP instead if you need OAuth.